**Paging through a telemetry destination's workspaces: is it `page=2`?**

*I saw a `page` parameter and started counting up from 1. Is that how it works, and how do I know when to stop?*

`page` is not a page number. On the Claude API's List Telemetry Destination Workspaces endpoint (a beta organization endpoint), the optional `page` query parameter is an opaque cursor, meaning a string that you copy from an earlier response and don't build yourself. Leave `page` out to get the first page. Then take the `next_page` value from that response and send it as `page`:

```bash
curl "https://api.anthropic.com/v1/organizations/telemetry_destinations/$DESTINATION_ID/workspaces?page=$NEXT_PAGE" \
    -H 'anthropic-version: 2026-10-21' \
    -H "Authorization: Bearer $ANTHROPIC_API_KEY"
```

Here `$NEXT_PAGE` holds the previous response's `next_page`. Stop when `next_page` is null, which marks the last page.